Joaquín maintains an open-source library and has a Claude Max subscription. He wants his CI pipeline to run Claude Code, but the runner has no browser where he could click through a sign-in.

The `claude setup-token` command is built for this. It generates an OAuth token for Claude Code that lasts one year, intended for CI pipelines, scripts and other environments without interactive browser login.

```bash
claude setup-token
```

The token authenticates with his claude.ai account, and it requires a plan that includes Claude Code, such as Pro, Max, Ultra, Team or Enterprise. His Max plan qualifies. He supplies it to the pipeline as the `CLAUDE_CODE_OAUTH_TOKEN` environment variable. It has limits: it can't establish Remote Control sessions or fetch claude.ai connectors, and bare mode (`--bare`) doesn't read it.